**Q: What does an actual event look like on the wire when it's pushed over `events/stream` in MCP?**

Each one is a `notifications/events/event` notification, as defined by the MCP Events extension (SEP-3415, created 2026-10-05). Its params hold `eventId`, `name`, `timestamp`, `data`, `cursor`, and `_meta` with the subscription ID, which is the `id` of the `events/stream` request.

```json
{"jsonrpc":"2.0","method":"notifications/events/event","params":{"eventId":"evt_001","name":"email.received","timestamp":"2026-02-19T15:30:00Z","data":{"messageId":"msg_xyz","from":"dsp@anthropic.com","subject":"MCP spec review"},"cursor":"historyId_99842","_meta":{"io.modelcontextprotocol/subscriptionId":1}}}
```

Framing depends on the transport. Streamable HTTP carries these notifications as SSE `data:` frames, while stdio carries them as newline-delimited JSON messages on stdout. Treat `data` as untrusted input, the same way you treat tool results.